Skills and the Model Context Protocol (MCP) are complementary, in Anthropic's description. MCP gives an agent access to tools and data from external systems. Skills teach the agent procedural knowledge, meaning how to use those tools to accomplish real work. Anthropic says that the most capable agents use both, and that skills are what make MCP servers scale beyond a handful of connections.